`send_email` in this Go example is an approval-gated tool for the Claude API SDK's beta tool runner (`BetaToolRunner`). Its schema comes from the tags on `SendEmailInput`. The handler denies first, sends second and reports last. `approved` and `sendEmail` are application functions, and `approved` must be safe for parallel calls because one turn's handlers run concurrently.

```go
type SendEmailInput struct {
    To string `json:"to" jsonschema:"required"`
}

sendEmailTool, err := toolrunner.NewBetaToolFromJSONSchema("send_email", "Send an email",
    func(ctx context.Context, input SendEmailInput) (anthropic.BetaToolResultBlockParamContentUnion, error) {
        if !approved(input.To) {
            return anthropic.BetaToolResultBlockParamContentUnion{}, fmt.Errorf("denied by the user: %s", input.To)
        }
        if err := sendEmail(input.To); err != nil {
            return anthropic.BetaToolResultBlockParamContentUnion{}, err
        }
        return anthropic.BetaToolResultBlockParamContentUnion{
            OfText: &anthropic.BetaTextBlockParam{Text: "sent to " + input.To},
        }, nil
    },
)
```